**So my scraper got rate limited by the MCP Registry, and my first instinct was to kick off a few fresh full downloads in parallel and keep whichever finishes. Bad idea? Any tips on being a polite client?**

Yes, avoid that. When a request to the MCP Registry fails or is rate limited, retry it with backoff, waiting between attempts, rather than restarting concurrent full downloads.

Three other habits apply to aggregators, the services that copy registry data downstream. Use an HTTP client that negotiates and decodes compression, such as curl with `--compressed`:

```bash
curl --compressed "https://registry.modelcontextprotocol.io/v0.1/servers?limit=100"
```

Persist the results locally. And avoid repeating a full crawl for each user request; answer users from the stored copy. The registry is in preview and provides no uptime or data durability guarantees.